**Is there a way to shorten history with no beta header at all?**

*Our team avoids betas where it can, and both Claude API compaction features are labeled beta.*

Running your own summarizer needs no beta header and no parameter, because it lives entirely in your code. You choose the timing, write the summarization call, its prompt and the history rewrite, and send your summary as a message of your own. You can keep recent turns word for word or run it in the background yourself.

It is the right pick when you already run a summarizer and it replaces the whole history with the summary. On models with preserved thinking, thinking in any turns you keep fails the prefix check. Otherwise, use compaction on demand wherever it is available.